**`initializeWithItem`, `login`, `logout` and `fetchUI`**

`initializeWithItem`, `login`, `logout` and `fetchUI` are the service lifecycle methods of the Zoom Contact Center iOS SDK, per the iOS reference map in the Zoom plugin. That plugin is a partner-built Claude plugin for Zoom integrations in Anthropic's knowledge-work-plugins repository, and the map sits in its contact-center skill. The map files these names under "Key Methods", in a group labelled "Service lifecycle" that comes between the interface group and the video group.

```
initializeWithItem
login
logout
fetchUI
```